A food truck owner is making his first hire and offers no health plan or retirement match, yet the draft letter has a paragraph about insurance and parental leave. The offer letter template in the job-post-builder skill of Anthropic's Small Business plugin tells him to remove it: the whole Benefits section is deleted when the employer has named no benefits program.

The template gives its reason directly: "A small business with none is common, and an unedited paragraph promising one is a promise the owner did not make." His letter therefore moves from Compensation straight to Conditions of Employment. An employer that does have a program keeps the section and lists 3–5 key benefits, such as medical/dental/vision insurance, 401(k) with employer match or paid parental leave, and the letter says full details will be provided during onboarding. The 401(k) example is a US term.